**In my Ruby chat loop I call `Anthropic::BetaFallbackState.new` right before each message goes to Claude. A fresh object every turn seemed safest. Correct?**

Move it out of the loop. When the Anthropic Ruby SDK retries refusals through `Anthropic::BetaRefusalFallbackMiddleware`, which is the route for providers without server-side fallback support, the rule is one state object per conversation. Build it when the conversation begins, then hand the same object to every `client.beta.messages` call in that conversation:

```ruby
state = Anthropic::BetaFallbackState.new  # once per conversation

message = client.beta.messages.create(
  model: provider_model_id,
  max_tokens: 16000,
  messages: conversation_messages,
  request_options: {fallback_state: state}
)
```

A different conversation gets its own state. The client must have been created with the middleware, and these requests leave out the `fallbacks` parameter.